`/fast [on|off]` toggles fast mode in Claude Code. It accepts `on` or `off` as an optional argument, and you can run it while Claude is working, not only between turns. In non-interactive mode, which you enter with the `-p` flag, the command's availability is limited.

```
/fast on
/fast off
```